**`sshConfigs` (beta)**

`sshConfigs` was added as a beta setting for third-party deployments in Claude Desktop v4.23118.0 (2026-11-05). It held SSH connections that were offered to everyone in Code's environment menu. Being listed there did not exempt a connection from the organization's host rules: each one was still checked against `sshHostAllowlist`.